A paralegal inherits a half-finished project to hire staff in New Zealand. Before reading any task list, she needs the basics: when the project began, how many people are planned and which jobs they will fill.

Those facts sit at the top of the YAML expansion tracker created by the international-expansion skill, part of the employment-legal plugin in Anthropic's claude-for-legal repository. The template opens with the work-product header, which comes from the `## Outputs` part of the plugin's configuration and differs by user role. The first top-level fields follow:

```yaml
country: [Country name]
country_slug: [lowercase-hyphenated]
kickoff_date: [ISO date]
first_hire_target: [ISO date or "TBD"]
headcount_12mo: [N]
roles: [list]
```

If she finds "TBD" in `first_hire_target`, that is an allowed value in place of a date. The field `headcount_12mo` holds the hires planned over 12 months.